The real-matter check in the cold-call-prep skill (Law Student plugin, Anthropic's anthropics/claude-for-legal repository) detects when a student is asking about a real legal situation instead of a hypothetical. It lists these signs to watch for: real names, real addresses, real dates, specific dollar amounts, wording such as "my landlord/boss/parent/friend" or "I got a ticket/letter/notice", and deadlines measured in days. The skill states that "Any one of these is a trigger."